**Q: I'm new to this. I assumed the Search tools in Claude's Trellis plugin only cover cases and filings, and that anything about people lives under Analytics. Is that so?**

That assumption is mistaken, because the Trellis plugin's Search group, whose tool names start with `Search-`, also has tools for people and parties. Judges are covered by `Search-search_judges` and `Search-get_judge_profile`. Experts have `Search-search_experts`, parties have `Search-search_parties`, and attorneys have `Search-search_attorneys`. Two further tools in the same group are `Search-get_specialties` and `Search-get_matter_types`. The Analytics group does include tools that concern judges and attorneys, such as `Analytics-get_judge_analytics`, but the search tools for judges, experts, parties and attorneys all sit under Search.